Amara built an MCP server that gives Claude Code tools for her warehouse's inventory system. Reading a transcript, she sees a call to one of her tools fail because it was made too early, before the tool had been loaded, and she wonders what the error hands back.

Claude Code 2.1.318 improved MCP tool errors for this case. A call made before the tool is loaded now returns the tool's input schema, the description of the inputs that the tool accepts. The error therefore shows what a call to that tool should contain. When Amara reviews such a failure on 2.1.318, she can expect to find her tool's input schema in the returned error.